**The block is in hand, the input is bad**

After `get_final_message()` in Python, `finalMessage()` in TypeScript, or a raw SSE read, a client has the `tool_use` block and its ID even if the eagerly streamed input (`eager_input_streaming`) proved invalid. The tool stays unexecuted and Claude receives the raw text so that it can retry. Serializing with a JSON library, never by joining strings, keeps embedded quotes escaped:

```python
{
    "type": "tool_result",
    "tool_use_id": tool_use_id,
    "is_error": True,
    "content": json.dumps({"INVALID_JSON": raw_input}),
}
```